**Our nonprofit's AI policy says "Memory: on," so I figured Claude would just remember our context. Do I have to do anything?**

Yes, there's a step for you. When your organization's policy has memory on, you switch it on in Claude under Settings > Memory. Doing so lets Claude keep your organization's context between chats.

Claude Academy's tutorial for nonprofits puts this instruction in the tools section of its example policy, written for the fictional Riverbend Community Services:

> Memory: on. Switch it on under Settings > Memory so Claude keeps Riverbend's context between chats.

Use your organization's Claude account for this, because the same example policy asks staff to keep work off personal AI accounts.